The clinical-trial-protocol skill, a Claude Code skill in Anthropic's anthropics/healthcare GitHub repository, has a Step 2 subskill titled "Clinical Protocol Foundation". Among its instructions, it tells Claude to generate Section 1 of a clinical study protocol, PROTOCOL SUMMARY, at a target length of 150 lines. That summary has three components: 1.1 Synopsis, targeted at 50 lines; 1.2 Schema, targeted at 30 lines; and 1.3 Schedule of Activities, abbreviated SoA, targeted at 50 lines. The skill's README describes its output as a preliminary protocol only, not an official FDA or IRB determination or approval.